# Shaping Claude's work in Claude Code: plans, permissions and output styles

Three Claude Code commands influence a session at different points: `/plan` before the work begins, `/permissions` when tools are used, and `/output-style` when you choose an output style.

**Planning first.** `/plan [open|description]` has Claude write a plan before it starts on the work, either in plan mode or in a sidebar. The description is optional and names the task to begin with, as in `/plan fix the auth bug`. To look at the plan that belongs to the session, run `/plan open` in a local terminal session, which shows it in the sidebar or in your editor. Opening it in the editor has a side effect: Claude Code turns on plan mode as well.

**Rules for tools.** Tool permissions are governed by three kinds of rule: allow, ask, and deny. `/permissions`, which also answers to the alias `/allowed-tools`, opens an interactive dialog for them. There you can see the rules grouped by scope, add a rule, remove one, and manage working directories. The same dialog covers auto mode in two ways. It lets you review the recent auto mode denials, and its **Auto mode** tab shows the auto mode classifier rules and lets you edit them. Users of the desktop app edit their settings files instead.

**Output styles.** `/output-style [style]` either lists the output styles or switches the session to one of them. For example, `/output-style concise` selects the style named `concise`. This command needs Claude Code v2.1.269 or later.

```text
/permissions
/output-style concise
/plan fix the auth bug
```